A platform engineer's nightly job logs only "400" when a role lookup fails. Each morning she guesses at the cause, because the status number alone covers more than one failure.

The job calls Get RBAC Role, the Claude API's beta endpoint `GET /v1/organizations/rbac_roles/{rbac_role_id}` for retrieving a role-based access control (RBAC) role, available to Claude Enterprise organizations only. This endpoint reports its specific error codes in the response body, as the value of `error.details.error_code`. Logging that value next to the status tells her which failure occurred. The codes are `organization_type_not_supported` (HTTP 400), `parent_organization_required` (HTTP 400) and `rbac_role_not_found` (HTTP 404).

Those three codes are not the only possible failures. Like any method of the Claude API, this one can also return the general HTTP errors, so her job needs a fallback branch for responses that match none of the three codes.